An advisor who finishes a portfolio review in Anthropic's Claude for Financial Advisors plugin is meant to see identical summary sentences at the top of the chat reply and at the top of the review file. Tables are left in the file. The reply offers between two and four directions for going deeper, and those directions sit directly beside the export question as the last two items, with nothing separating them. The portfolio-rebalance-review skill calls this instruction to Claude its Summary-First Convention.